Test-driven development (TDD) pairs well with a Claude Code cloud session, a session that runs on cloud infrastructure against your GitHub repository. Claude first writes tests that define the expected behavior, then implements the code that makes them pass. The tests act as clear validation criteria, and Claude uses test failures to identify and fix problems without your supervision. The approach works particularly well for backend changes whose behavior can be validated through automated testing.